An engineer at a freight-tracking startup has a working terminal command that lists the team's agents. He wants to see its HTTP traffic once, but isn't sure where in the command line a troubleshooting switch belongs.

Commands in `ant`, the Claude Platform CLI, follow the pattern `ant <resource>[:<subresource>] <action> [flags]`. The `--debug` flag is one of the global flags, and it can be placed straight after `ant`, ahead of the resource and the action:

```bash
ant --debug beta:agents list
```

In this command `beta:agents` is the resource and `list` is the action. The `beta:` prefix is there because agents are in beta. With `--debug` in front, the CLI prints the exact HTTP request and response, both headers and body, to stderr. API keys are redacted in the output, and the rest of his command stays as it was.